**`sources.model.slack_channel` in `anthropic_beta_claude_tag_slack_channels`: what's inside?**

A single read-only string, `slack_channel_id`. It holds the channel's identifier, which starts with `slch_`. The `slack_channel` level has this one attribute in both `items.sources.model` and `items.sources.reply_mode`, the objects in the Anthropic Terraform provider's data source that say which settings level a channel's model or reply mode comes from. The full paths are:

```
items.sources.model.slack_channel.slack_channel_id
items.sources.reply_mode.slack_channel.slack_channel_id
```

Take care with the name. The data source also has an optional top-level argument called `slack_channel_id`, and that argument expects Slack's identifier for the channel, as in `slack.channel_id`, not the `slch_` one. The nested attribute and the argument share a name but carry different kinds of identifier.